# Self-test: where a Claude thinking budget is listed

Extended thinking is the deprecated Messages API setting `thinking.type: "enabled"` with `budget_tokens`, which gives an earlier Claude model a token budget for reasoning. Try each question before reading its answer.

**1. A team can call Claude through Claude Platform on AWS, Google Cloud and the Claude API. Which route lists Claude Mythos Preview for extended thinking?**

The Claude API alone, through the Messages API. No Amazon Bedrock, Claude Platform on AWS, Google Cloud or Microsoft Foundry offering includes that model for the feature.

**2. Name the AWS offerings that list Claude Opus 4.5 for extended thinking.**

There are two, Claude Platform on AWS and Amazon Bedrock (bedrock-runtime), and both mark it available. The remaining Amazon Bedrock offering covers just Claude Haiku 4.5.

**3. A Microsoft Foundry deployment hosted on Azure wants a budget with Claude Sonnet 4.6. Is that combination listed?**

No. On Microsoft Foundry, Claude Sonnet 4.6 appears only under the hosted-on-Anthropic option, and there it is deprecated, as is Claude Opus 4.6. Claude Opus 4.5 is likewise limited to Anthropic hosting, with the status available. Claude Haiku 4.5 is the model that both hosting options list as available.

**4. An agent in Managed Agents is switched from a Claude 4.5 model to a newer model. What happens to its thinking mode?**

It goes from manual thinking, with a fixed budget that Managed Agents sets and the developer cannot alter, to adaptive thinking. The developer supplies `budget_tokens` in neither case and uses effort on the agent's model instead.

**5. What does Claude 4.7 do with a request that uses extended thinking?**

It rejects the request with a 400 error, as later models do.